Keiko manages a recipe-planning agent on Amazon Bedrock and has attached a container of memories called "Store A". She wants the agent to know that it holds dietary likes and past menus, and a terse label doesn't say so.

The `description` parameter of a memory store solves this. A memory store, in the Managed Agents beta of the Claude API on Amazon Bedrock, is a named container for agent memories. Its optional `description` is free text of up to 1,024 characters saying what the store contains, and the agent sees it in sessions that attach the store. Keiko therefore writes it for the agent as the reader when she calls `POST /anthropic/v1/memory_stores`:

```json
{
  "name": "Household Meals",
  "description": "Dietary likes, disliked ingredients and menus already served."
}
```